**Team conventions for eval runner authors**

These conventions apply to runners written for `/claude-api hillclimb`, the Claude API workflow for iteratively improving a Claude-powered app against a fixed eval. A runner writes result rows and conversation traces, and a full or lite report is built from them.

**Describe every artifact with the same object.** An entry in an `attachments` list takes a `kind` and a `ref`, and `alt` may be added as a description. Typical kinds are `pdf`, `html`, `image`, `svg`, `json`, `text` and `file`.

**Write paths from the flow root.** This holds no matter which report will be built.

```json
{"kind":"svg","ref":"v2/out/case_21.svg","alt":"generated diagram"}
```

An absolute path from a developer's machine does not meet the convention.

**List an output once.** Put it in the turn's `attachments` and leave the response text as plain source. The full viewer follows a one-slot-per-artifact rule, so a turn with `attachments` loses the inline-render toggle on its fenced blocks. This is expected behavior and needs no workaround.

**Expect large files to be links.** The full viewer embeds files smaller than about 2 MB in `report.html`. Anything bigger stays a download link, which keeps the report's size under control.

**Choose the data split by counting prompts.** How the prompt set is divided depends on its size. Use the lightest structure whose held-out number, meaning a score from cases not read during tuning, can be trusted. Train and test is the default. An extra validation slice is an option at around 150 cases or more and is usually not worth the bookkeeping.